Pattern B, titled MCP-first AI tool workflows, is a two-step chaining pattern in the "APIs vs MCP Routing" guide of the partner-built Zoom plugin for Claude. MCP stands for Model Context Protocol. The pattern chains these plugin skills:

1. `zoom-oauth` for the user OAuth token that the MCP server requires.
2. `zoom-mcp` for semantic meeting search, summaries, recordings/transcripts and tool invocation.